Out of habit, the developer of a used-car valuation service typed `stream, err :=` when connecting to the agent's live updates, and the Go build failed with an assignment mismatch.

`client.Beta.Sessions.Events.StreamEvents` in the Anthropic Go SDK returns one value, the server-sent events (SSE) stream for a Claude Managed Agents session. Its arguments are a context, the session ID and `anthropic.BetaSessionEventStreamParams{}`. Errors are collected from `stream.Err()` once the `stream.Next()` loop has finished.

```go
stream := client.Beta.Sessions.Events.StreamEvents(ctx, session.ID, anthropic.BetaSessionEventStreamParams{})
defer stream.Close()
for stream.Next() {
    // handle stream.Current()
}
if err := stream.Err(); err != nil {
    panic(err)
}
```

`client.Beta.Sessions.Events.Send`, which posts messages and tool confirmations to the session, behaves differently. It hands back an error alongside its result, and that error is tested right at the call, as in `if _, err := ...; err != nil`.